**Why a C# WinForms app needs a bridge to Zoom's Video SDK**

C# WinForms apps that use Zoom's Video SDK on Windows have to go through a C++/CLI wrapper, a bridge layer placed between the .NET code and the SDK. The partner-built Zoom plugin's UI Integration Guide gives the reason: the SDK itself is native C++. That same fact lets Win32 C++ programs skip the wrapper and call the SDK on their own. The native library in question ships as `videosdk.dll`.